A monitoring agent at an airline graphs how much request allowance its Slack automation has left. It crashed after a key was mistyped, because the error response lacked the values that the graph reads.

In the Claude Tag API (beta, Claude Enterprise organizations only), three headers describe the read or change budget that a request was checked against:

* `anthropic-ratelimit-requests-limit`
* `anthropic-ratelimit-requests-remaining`
* `anthropic-ratelimit-requests-reset`

They appear once that check has happened, whatever status the response has. A request turned away earlier carries none of them. That covers a wrong key, scope, or headers. It covers an organization without the API, where every request returns `404`. It also covers the access error for an organization that isn't enabled for changes or has a restricted compliance configuration.

The agent should treat the three headers as optional and skip the data point when they are absent.